Attaching a folder to a Cowork task is how a user of Claude Desktop on Claude for Government gets results into a particular location on the device. Cowork is the mode for longer tasks with a local workspace folder. The user takes two actions: attach the folder to the task, and ask Claude to save the files there. An attached folder is one of the places on the device where Claude creates files.